**Say a figure differs between two slides, or the text claims something that the data contradicts. How does the ib-check-deck report write those up?**

Both go under Critical Issues in the Deck Check Report template of ib-check-deck, a Pitch Agent skill in Anthropic's anthropics/financial-services repository. A Number Consistency entry names the issue and slides, lists each slide's value and recommends an action. A Data-Narrative Alignment entry quotes the claim, states the contradiction that the data shows and recommends an action.

```markdown
### Number Consistency
1. **[Issue name]** (Slides X, Y)
   - Slide X: [value]
   - Slide Y: [value]
   - Action: [recommendation]

### Data-Narrative Alignment
1. **[Issue name]** (Slides X, Y)
   - Claim: "[quoted text]"
   - Data shows: [contradiction]
   - Action: [recommendation]
```